"Let's use the throwaway key for now and swap in the real one next sprint," suggests a developer on a hotel-review summarizer. He intends to delete the temporary AWS KMS key afterward.

That plan fails on Claude Platform. Attaching a customer-managed encryption key (CMEK) to a workspace is permanent: the key can't be removed from the workspace, and it can't be replaced with another. Deleting it is worse, because Anthropic can't recover the data that a deleted key protects. The team should create the key it means to keep, add it under **Encryption keys** on the Claude Console's Data retention page, click **Verify**, and only then select the workspace, choose the key under **Encryption key**, click **Save**, tick the confirmation checkbox and click **Confirm**.